**Worked example: a refactor on Claude Code 2.1.280**

A developer named Priya updates Claude Code and runs a version check:

```bash
claude --version
```

It reports 2.1.280, the release of September 22, 2026. Four of its changes come up during her refactor.

She works with Opus, and this version made Claude Opus 5.5 (`claude-opus-5-5`) the default Opus model. For her cost estimate she notes its launch figures: 1M context, $4/$20 per Mtok (million tokens), and $0.20/Mtok for Opus 5.5 cache reads.

In the VS Code extension she types `/skills`, a command the release added. It opens the Slash commands dialog, where every skill appears with its source, token estimate and on/off state. She clicks one that she doesn't need and turns it off. Next she uses `/plan`, also new in that version, which can switch to plan mode, send a first planning prompt or show the session's plan. Once the plan is settled, `/export` lets her copy or save the conversation as plain text for a colleague.

Later she continues in Claude Code's fullscreen mode and presses `ctrl+l`, expecting the transcript view to clear. The screen redraws instead. Version 2.1.260 had made `ctrl+l` / `cmd+k` clear that view, and 2.1.280 reverted the change.

Before running `/ultrareview`, she spots a file called `kubeconfig (1).yaml` in the project folder. The same release improved `/ultrareview` uploads so that renamed copies of key files, such as that one or `id_rsa copy`, also stay on the machine.